The `fallbacks` field turns on server-side fallback, a beta feature of the Claude Messages API that retries a refused request on another model in the same call. It conflicts with three things. A request can't combine it with batch processing, with a fallback credit token, or with the client-side fallback middleware, where the SDK does the retry. A request that uses any of the three has to leave `fallbacks` out.